# The `anthropic_beta_external_storages` data source

The Anthropic Terraform provider, published as `anthropics/anthropic` and in public beta, manages an Anthropic organization and its Claude Managed Agents resources as code. One of its data sources, `anthropic_beta_external_storages`, lists External Storage entries, each of which describes a cloud bucket. The results come back in `items`, a read-only list attribute.

None of the data source's arguments is required. The three that it accepts, `betas`, `max_items` and `user_profile_ids`, are all optional, so an empty block is a complete configuration:

```hcl
data "anthropic_beta_external_storages" "all" {}
```

## What an item contains

Every element of `items` has eight read-only attributes. `id` identifies the storage, and `display_name` is its human-friendly name, which is null if none was set. `created_at` and `updated_at` are strings. `user_profile_id` names the user profile that the storage is bound to, or is null. `setup_template_version` is also a string. The last two attributes, `provider_config` and `status`, are nested structures.

`provider_config` describes where the bucket is and has two nested blocks, `aws` and `gcp`. In the `aws` block, `account_id` is the 12-digit ID of the AWS account that owns the bucket, `bucket_name` is the name with no `s3://` prefix, and `region` is the bucket's AWS region.

`status` has four nested blocks: `active`, `available`, `draining` and `pending_configuration`.

Because the provider is beta pre-release software, Anthropic warns that breaking changes may require updates to a configuration.